A travel assistant checks the weather in two cities, one tool call at a time, and the first forecast may change which city it checks next. For that decision to be reasoned, the model has to think after a tool result arrives, in addition to any thinking before the first call. On the Claude API, Claude Sonnet 5.6 can do this because it always uses adaptive thinking, which carries the behavior automatically. The name for thinking between tool calls, about each result and ahead of the next step, is interleaved thinking.